The example `resources/list` result in the Model Context Protocol (MCP) 2026-07-28 specification holds `resultType`, a `resources` array, `nextCursor` for the next page, and the caching fields `ttlMs` and `cacheScope`. Its resource entry has `uri`, `name`, `title`, `description`, `mimeType`, and `icons`, and each icon has `src`, `mimeType`, and `sizes`.

```json
{
  "jsonrpc": "2.0",
  "id": 1,
  "result": {
    "resultType": "complete",
    "resources": [
      {
        "uri": "file:///project/src/main.rs",
        "name": "main.rs",
        "title": "Rust Software Application Main File",
        "description": "Primary application entry point",
        "mimeType": "text/x-rust",
        "icons": [
          {
            "src": "https://example.com/rust-file-icon.png",
            "mimeType": "image/png",
            "sizes": ["48x48"]
          }
        ]
      }
    ],
    "nextCursor": "next-page-cursor",
    "ttlMs": 300000,
    "cacheScope": "public"
  }
}
```